A library digitization project asked an agent to check 3,000 scanned records with one helper per record, and the job stopped partway with `thread_limit_error`. It ran as a workflow run in Claude Managed Agents (beta): one execution of a program that the agent writes to run many agents.

A workflow can start 1,000 agents over its run's whole life. When it asks for more, the server doesn't start another agent, and the run ends with `thread_limit_error`. The developer can describe the work so that each helper takes several records, or split it over several runs, since a session can start any number of runs over its life. Counting threads is not the same as counting agents: the server can run a failed agent again on a new thread, so a run might have more than 1,000 threads.